**Balancing coverage, speed and maintenance in a test strategy**

Designing a test strategy or test plan that weighs coverage, speed and maintenance against one another is the task Anthropic assigns to one skill in its Engineering plugin. That skill is named testing-strategy. Anthropic publishes it on GitHub in the anthropics/knowledge-work-plugins repository, at the path `engineering/skills/testing-strategy/SKILL.md`. It is part of the Engineering plugin, which is installed with these two commands:

```bash
claude plugin marketplace add anthropics/knowledge-work-plugins
claude plugin install engineering@knowledge-work-plugins
```